**Q: Where does the money saved by a Claude upgrade come from: cheaper runs, or fewer failures?**

Either one, depending on how well the older model already handles the work.

When it already solves most tasks, the cost of each attempt drives the saving. On Anthropic's SWE-bench Pro subset, Claude Opus 5 at its default `high` effort solved 91.9% of tasks and Claude Opus 5.5 at its default `medium` solved 92.8%. The scores were about the same, but Opus 5.5 cost 78% less per solved task.

When the older model mostly fails, the pass rate drives it. On Terminal-Bench 3 at `high` effort, moving from Claude Opus 4.8 to Claude Opus 5 lifted tasks solved from 15% to 41%, and cost per solved task fell from $63 USD to $28 USD, a 56% saving.